Getting the research analyst into a local browser involves a one-time step and a recurring one. Agent provisioning happens a single time, through `npm run setup`. Each time the server is wanted, `npm run dev` starts it, and the chat page is served at `http://localhost:3000`. These are the run instructions for the Chat SDK × Claude Managed Agents quickstart, kept in `managed-agents/chat-sdk` of Anthropic's claude-quickstarts repository.